**Q: Skills served over MCP are just Markdown and some files. Why does the Skills Extension treat them as a security concern?**

Because of what that text does. A skill is a directory, minimally a `SKILL.md`, that gives an agent workflow instructions. SEP-2640, the MCP Skills Extension proposal (created 2026-04-23), points out that skill content is instructional text delivered to a model, which makes it a prompt-injection surface, and the extension imposes security requirements for that reason.

For example, hosts MUST treat MCP-served skill content as untrusted model input and apply the same prompt-injection defenses used for any server-provided text. Being connected does not make a server's skill content authoritative. Hosts MUST also tag the content with its originating server's identity when it enters the model's context.